**Managed precedence for the proxy keys**

`egressProxyUrl` or `egressProxyPacUrl` set in an MDM profile or registry policy takes precedence over a local configuration file in Claude Desktop on 3P. Setting either one through MDM or the registry makes the app ignore both keys in the local file. Some other keys in the profile, such as `disableAutoUpdates`, do the same. The two proxy keys pin a proxy address or a PAC (proxy auto-configuration) script and require Claude Desktop 1.44121.1 or later.